**Fetching Claude Code organization settings from behind a proxy**

When developers' machines reach Anthropic only through a proxy, the fetch of server-managed settings in Claude Code needs that proxy configured somewhere other than the cached server payload, whose proxy values are withheld until the server confirms them. User settings and the shell environment both work, and so does an endpoint-managed `env` block (MDM or `managed-settings.json`) on v2.1.223 or later. Having `ALL_PROXY` name the proxy is no reason to skip this step: the variable to set is `HTTPS_PROXY`.